**Finding out why the app wasn't recognized**

Instead of guessing, Wei decodes JWTs by hand every time `auth.claude.com` rejects his pottery-studio booking app's identity. There is a quicker route for two of the three endpoints.

Claude Platform OAuth (beta) returns `invalid_client` from the pushed authorization request (PAR) and token endpoints when the client ID is unknown or the client assertion failed a check. The client assertion is the short-lived JWT that his identity provider signs to authenticate the app. For these endpoints, Wei can open the app's **Client authentication history** in the Claude Console, which says which check failed.

The revocation endpoint, `https://auth.claude.com/v1/oauth/revoke`, isn't recorded in that history. When `invalid_client` comes from there, he checks the assertion against the required claims himself. For example, `iss` must be his identity provider's issuer, and `aud` must be the app's configured audience.